**Is there a way to ask Claude about my Spanner data in plain English instead of writing queries myself?**

Yes. The Claude Marketplace lists a plugin called Spanner, filed under its Databases category, and its stated purpose is to "Connect and interact with Spanner data using natural language." In practice, that means you phrase what you want in ordinary words and work with your Spanner data that way. To find it while browsing the marketplace, look among the Databases plugins for the name Spanner, then use the listing's Add to Claude button.